**Where do the Common Room connector's answers in Claude come from?**

Common Room claims, in its Claude marketplace listing, that they come from your own data. The listing names four inputs: your CRM fields, scores, enrichment and signals. It says that "Every result is grounded in real context, real prioritization, and real revenue opportunity" drawn directly from those inputs. The stated aim is that "you always know what's actually happening in your accounts." This is the vendor's description of its product, and by its wording it applies to every result the connector returns.